**Does Anthropic run a cleanup job against our GCS bucket, or do we schedule deletions ourselves?** *First week with Enterprise Frontier Safeguards, and we store data in our own Google Cloud Storage bucket.*

You don't need to schedule anything. With customer-owned storage for Enterprise Frontier Safeguards (EFS, in beta) on Google Cloud Storage, the bucket's own lifecycle rules remove Sealed Safety Data. They work object by object, deleting each one after it's 28 days old. An object written today therefore stays for four weeks before the rules take it out. Don't change those lifecycle rules. This 28-day behavior describes Google Cloud Storage buckets only, and Amazon S3 buckets used for EFS follow a different deletion process.